Cost guidance written in a separate document helps only if members go and find it. Claude Enterprise offers a way to deliver such guidance at the point of use, within the conversation where tokens are being spent: organization instructions. An admin might ask there for short answers unless more is requested, for use of only the files a task needs, and for the highest effort to be saved for demanding work. This can influence what Claude produces, but it enforces no hard limit on spend.